A PHP application that keeps its configuration in environment variables can create a Claude Platform on AWS client with an empty constructor, provided `AWS_REGION` and `ANTHROPIC_AWS_WORKSPACE_ID` are both set. One that prefers explicit configuration passes `awsRegion` and `workspaceId` instead. Both styles start from `composer require anthropic-ai/sdk aws/aws-sdk-php`:

```php
// from the environment
new Anthropic\Aws\Client();

// explicit
new Anthropic\Aws\Client(awsRegion: '...', workspaceId: '...');
```

Neither value has a default fallback. The class used in both cases is `Anthropic\Aws\Client`.